**Q: I'm filling in the metrics block for the Claude Code ROI report prompt from the monitoring guide. What fields does it have, and are the numbers in it real benchmarks?**

The numbers are sample data, and the anthropics/claude-code-monitoring-guide repository says to adjust them to match your actual telemetry data. The JSON has nine top-level fields. Six are flat: `claude_code_sessions`, `total_cost`, `pull_requests`, `avg_session_duration`, `top_users` (a list) and `cost_per_pr`. Three are nested objects. `token_usage` holds `input_tokens`, `output_tokens`, `input_cost` and `output_cost`. `tool_usage` holds counts for Edit, MultiEdit, Write, Read and Bash. `tool_acceptance_rates` covers only Edit, MultiEdit and Write. With quotes escaped for the shell string, that last object reads:

```
\"tool_acceptance_rates\": {
  \"Edit\": 0.81,
  \"MultiEdit\": 0.92,
  \"Write\": 0.65
}
```